A cardiology fellow drafted a forty-word name for her Phase 2 study, and the department coordinator kept filing it with a similar trial. She looked at the guidance in FDA-Clinical-Protocol-Template.md, the template bundled with the clinical-trial-protocol skill, a Claude Code skill in Anthropic's anthropics/healthcare GitHub repository.

The template says a protocol title should be easy to remember, recognizable by administrative support staff, and sufficiently different from other protocol titles to avoid confusion. In its words, "Brevity with specificity and neutrality is the goal."

It also allows a "short title," such as an abbreviation that refers to the study title. She can enter the short title on the title page, and from then on use it throughout the document in place of the full title. That keeps the precise wording in one place and gives staff a handle they can recognize.